Daniel is writing the small script that fetches a token for his team's private plugin catalog, and he is about to hard-code the proxy address because he doesn't know what environment the script will start in.

Claude Desktop on 3P usually supplies it. A plugin marketplace's `credentialHelper` script gets `HTTPS_PROXY` and `HTTP_PROXY` resolved for the marketplace's host, unless the environment that starts Claude Desktop already sets proxy variables. For a direct connection, both variables are empty. When a proxy is set, `NO_PROXY` lists `localhost`, `127.0.0.1` and `::1`.

His script should also handle two cases in which it gets no proxy variables at all: when the proxies for the marketplace's host are all SOCKS proxies, and when Claude Desktop can't resolve a proxy.